An investigator in a university's legal office has eight witnesses to see in one week. He asks whether Claude could question a few of them, or at least handle the warnings for him.

Under the internal-investigation skill in the employment-legal plugin of Anthropic's claude-for-legal repository, the answer is no on both counts. The skill logs interview notes, but it does not interview witnesses. It tracks whether Upjohn warnings were given, but it does not give them and does not replace them.

So a person conducts each interview and delivers any Upjohn warning, and the skill keeps the record afterward. That record is used later. The investigation memo's table of interviews is populated from log entries with `source_type = interview`, and the brief that non-lawyers take to an attorney before an external response includes "Upjohn warnings given or not".